`/claude-approvals` is a Claude Code command that has Claude write or change a policy file for Claude Approvals, the GitHub check that reports who still has to approve a pull request. Type it at the Claude Code prompt in your repository, followed by what you want. It requires Claude Code v2.1.331 or later, along with feature-flag fetching. For example:

```text
/claude-approvals ask for two people on each change and have Claude only comment
```